The volunteer who handles newsletters for a youth football club wants to turn a photo of the team mascot into a sticker. Before adding any tool to Claude, he has two questions: what comes with it, and which outside site does it connect to?

The Claude marketplace listing for the Background Remover plugin answers both under "What's included." The plugin has two components. The first, Megascenes Background Remover, connects to megascenes.com. The second is named `background-remover`, and its description says to use it when a person asks for a background to be removed, a cutout, or a transparent PNG of a subject.

The connection to megascenes.com fits what the plugin does, since it cuts subjects out of photos or images held in the user's MegaScenes library. For the mascot sticker, that library is where his photo has to be.